**Claude Code 2.1.349 to 2.1.351: a release timeline**

Claude Code is Anthropic's agentic coding tool for the terminal, the IDE and GitHub. These three consecutive releases were uneven in size: the first carried a long list of changes, and the other two carried a single line each.

**2.1.349.** Several of the changes in this release added features or removed them.

- Subscribing to events from MCP servers arrived as an opt-in beta for the Pro, Max and Ultra plans. The changelog pointed readers to https://code.claude.com/docs/en/mcp and asked for feedback at https://github.com/anthropics/claude-code/issues.
- A built-in plugin called Claude Platform was added. It searches the Claude API docs as you build, it is offered on Pro, Max and Ultra in interactive terminal sessions, and `/plugin` is where you turn it off.
- The default cap on subagents running at once in a session rose from 20 to 64. A machine with 4 GB of memory or less gets 32 instead, and `CLAUDE_CODE_MAX_CONCURRENT_SUBAGENTS` chooses another number.
- Standalone Claude Design had closed, and the design commands changed to match. `/design-sync` now publishes only to Design System artifacts, while `/design-login`, `/design consent` and `/design revoke` were removed.

**2.1.350.** The whole changelog entry reads "Bug fixes and reliability improvements".

**2.1.351.** This entry repeats the same line, "Bug fixes and reliability improvements", and lists nothing else.

Someone who moves from 2.1.348 to 2.1.351 will therefore find the itemized changes of that span under 2.1.349.